**Where to browse verified and community integrations for Claude**

Someone curious about which outside services Claude can be linked to needs a place to look through the options. Some of those integrations are verified, and others are community integrations. Both groups appear together in a single catalog in claude.ai that users can browse, so there is no need to assume that it shows only verified entries. That catalog is named the Connectors directory.